A second application isn't needed from a customer that Anthropic has already approved: linking the user profile that its Claude Platform vendor created is what it does. Other customers seeking zero data retention (ZDR) on Covered Models apply, and the applicant must be an admin of the customer's Anthropic organization. Having no organization isn't an obstacle, since one can be created from what the vendor makes for the profile and sends, the enrollment link.